Visitors at a trailhead kiosk ask about hiking routes and watch the answer arrive piece by piece. The kiosk's developer handles only the streamed text and throws away every other event, so there is no record of when older trail lookups were dropped from the prompt.

For streamed Messages API responses that use context editing (in beta on the Claude API, header `context-management-2025-06-27`), that record is in one of the discarded events. The final `message_delta` event holds `context_management.applied_edits`, the list of edits the server applied. It is a sibling of `usage` and of `delta`, which contains `stop_reason` and `stop_sequence`:

```json
{
  "type": "message_delta",
  "delta": {
    "stop_reason": "end_turn",
    "stop_sequence": null
  },
  "usage": {
    "output_tokens": 1024
  },
  "context_management": {
    "applied_edits": [
      // ...
    ]
  }
}
```

The stream handler should read that last `message_delta` and log the array.